**Two Slack workspaces, or two Gmail accounts, in one Zapier build**

A business owner with both a personal and a work Gmail, or with two Slack workspaces, has more than one Zapier connection for a single app. Contesting which should hold the default slot is not how Anthropic's small-business plugin handles this. Its build-connector skill names the wanted account on every execution: each call to `execute_zapier_read_action` or `execute_zapier_write_action` carries that account's own `connection_id`.